**Q: I've built a plugin for Claude Code. Is there a built-in way to test whether it actually does its job?**

Yes, the `claude plugin eval` shell command does this. It runs your Claude Code plugin against a suite of test cases and scores the results. Every case pairs a realistic prompt with at least one grader, which is a pass/fail check on what Claude produced. A grader might match a regex against Claude's reply, confirm that a particular tool was called, or hand the reply to a second model that judges it against a rubric. The command needs Claude Code v2.1.269 or later, and each eval run and judge grader is a real model call on your account.